**Troubleshooting: extra nonce Secrets after restarting cma-dispatcher**

**Applies to:** `cma-dispatcher`, the process that gives Claude Managed Agents (CMA) sessions their Kubernetes sandbox pods, running with `-claim-mode direct`. In that mode it creates each Sandbox directly, along with a Secret holding a nonce that the pod's `fetch` container reads and presents to the dispatcher as proof of identity.

**Symptom:** after one or more dispatcher restarts, a Sandbox has older nonce Secrets in the namespace alongside its current one.

**Cause:** this is expected behavior. Every re-arm that follows a restart leaves the previous nonce Secret where it was, because deleting Secrets is outside the dispatcher's permissions. The leftover goes away only when its Sandbox is deleted.

**Why the dispatcher cannot tidy up:** it holds exactly one verb on Secrets, `create`. That lets it write a nonce Secret once. Reading, changing and deleting the Secret afterwards are all unavailable to it.

**Resolution:** the dispatcher's Role is not missing a verb. Each nonce Secret is owned by its Sandbox through an ownerReference, and Kubernetes garbage-collects it by way of that reference. A Sandbox that is re-armed several times over a long life keeps its earlier Secrets for as long as it exists.

**Related check:** if your chart install's Role has no Secrets rule at all, look at the platform setting. The Role ships with the grants of the claim path (`-claim-mode sandbox_claim`), and the direct path's grants, `create` on `secrets` among them, appear only with `platform: gke`. Upstream installs go without those grants so that they never carry verbs they do not use.